`secret_store.prefix` must end in a character that fits the store named in `secret_store.type`. On a self-hosted Claude Managed Agents server, this prefix begins the name of every secret that the server creates in its secret manager. The permitted endings are:

- `azure_key_vault`: `-`, as in `cma-`
- `gcp_secret_manager`: `-` or `_`, as in `cma-` or `cma_`
- `aws_secrets_manager`: `/`, as in `cma/`
- `hashicorp_vault`: `/`, as in `cma/`